A solutions architect is sketching database tables for an application that uses Claude Managed Agents, in beta, on Amazon Bedrock. His first draft gives each session a single line of work, so one table covers everything. Then he notices that a session can involve more than one.

The concept he needs is the session thread. On Amazon Bedrock, a thread is an execution thread within a session. Every session has one primary thread, and it can also have child threads: none, one or many. The relationship is therefore one session to at least one thread.

He splits the design into a sessions table and a threads table linked by `session_id`. This also explains why the Archive Session Thread endpoint, `POST /anthropic/v1/sessions/{session_id}/threads/{thread_id}/archive`, names a specific thread as well as its session.